A property-management firm lets Claude script lookups of repair tickets across its buildings. A reviewer must approve the function that sends lookup results back so that the paused script can continue, and she wants a short checklist.

The feature is programmatic tool calling on the Claude API, where a model such as Claude Opus 5.6 calls tools from code in a code execution container (tool version `code_execution_20260120` or later). On the request that returns a result, three details matter:

1. The user message carrying the result holds `tool_result` blocks and nothing else.
2. The `container` ID from the paused response is passed. A continuation with pending programmatic calls and no container ID is rejected.
3. The `tools` array is the same as in the original request, because the code execution tool must be present for the code to resume.

The request also carries the full conversation history.